Anthropic's automated safety monitoring checks the traffic of Claude workspaces on Enterprise Frontier Safeguards (EFS), which is in beta. It consists of automated systems that look for patterns of misuse across many requests, and no person sees your content at that step. Customers can't extend it: EFS gives you no way to add classifiers of your own.